`/analyze`, part of Anthropic's Data Analyst plugin, lists five validation checks for Claude to run before sharing results:

- **Row count sanity**: whether the number of records makes sense.
- **Null check**: whether unexpected nulls could skew results.
- **Magnitude check**: whether numbers are in a reasonable range.
- **Trend continuity**: whether time series have unexpected gaps.
- **Aggregation logic**: whether subtotals sum to totals correctly.

If any check raises concerns, Claude is to investigate and note caveats.